**`PreSkillShellCommand`**

`PreSkillShellCommand` is a hook event in Claude Code, one of the lifecycle points where user-defined hooks run. It concerns skills, which give Claude additional instructions and executable commands. A skill can have an injected shell command, and this event fires before that command runs. A hook registered under `PreSkillShellCommand` can block the command.